Andre, an indie app maker, leaves his MacBook asleep over lunch with a Claude Code session open. When he returns he signs in with claude.ai, and the terminal answers:

```text
Couldn't save your login. If your Mac's keychain is locked, unlock it and log in again.
```

The `Couldn't save your login` error means that he signed in with claude.ai but Claude Code couldn't save the login to its credential store. As a result, the login didn't complete.

On macOS, this can happen when the login keychain locks, for example on sleep or idle, after Claude Code has already read or saved credentials in it during the same session. Andre's lunch break fits that pattern. He unlocks the login keychain and runs `/login` again.